# FAQ: Limits, Refusals and Error Codes in the Anthropic Java SDK

**How can a Java program continue a Claude response that stopped at a limit?**
It sends the `resumption-2026-10-08` beta and enables `resumption`. The Anthropic Java SDK gained this support in version 3.27.0 (2026-12-22).

**Which parameter controls how long the server works on a request?**
That parameter is `server_timeout_minutes`, which arrived in 3.27.0 together with resumption.

**How is the category of a refusal read on a beta message?**
Since 3.27.0, the code starts from the message's stop details, narrows them to the refusal, and then takes the category:

```java
message.stopDetails().flatMap(BetaStopDetails::refusal).flatMap(BetaRefusalStopDetails::category)
```

Here `message` is the beta message, `BetaStopDetails::refusal` selects the refusal variant, and `BetaRefusalStopDetails::category` returns its category.

**Does the refusal category also show up in traces?**
Yes. Version 3.22.0 (2026-12-14) added the refusal category to the OpenTelemetry spans that the client produces.

**Which error codes were added in versions 3.24.0 through 3.26.0?**
Four codes were added across three releases:

| Error code | Version | Date |
|---|---|---|
| `organization_mcp_servers_disabled` | 3.24.0 | 2026-12-16 |
| `organization_media_urls_disabled` | 3.24.0 | 2026-12-16 |
| `schema_compilation_rate_limit_exceeded` | 3.25.0 | 2026-12-18 |
| `cmek_not_approved` | 3.26.0 | 2026-12-21 |

**Was `cmek_not_approved` tied to a particular operation?**
It was added to message creation, so error handling around the creation of messages is the place to account for it.